**Inventory worksheet: moving a prototype onto GA Claude Managed Agents**

A prototype written against an earlier API or a preview shape does not have to be abandoned, because migration paths lead from those to generally available (GA) Claude Managed Agents. Before starting, list what the prototype does and write down the Managed Agents feature that covers each item.

| What the prototype does | Managed Agents feature | Points to settle |
| --- | --- | --- |
| Calls tools on an MCP (Model Context Protocol) server | MCP connector | Declare the server on the agent; vault-based credentials are injected at the session |
| Works on source code from GitHub | `github_repository` resource | Mounting several repositories; token rotation |
| Reads input documents and produces results | Files | Upload, mount paths, session resources; listing and downloading a session's outputs |
| Splits work among several agents | Multi-agent orchestration | Composition pattern, sub-agent invocation, result handoff |
| Bundles reusable know-how | Skills | Packaging and loading model |
| Remembers things | Memory resource | Scoping and lifecycle |
| Reports on its own activity | Observability | Logging, tracing, usage telemetry |
| Notifies another service | Webhooks | Endpoint registration, HMAC signature verification, supported event types |

The first row needs two entries on the migration plan. If the prototype kept an MCP server's address and its secret side by side, those now separate: the declaration belongs to the agent, while the credential lives in a vault, the Managed Agents resource that holds credentials, and arrives at the session.

For the last row, compare the notifications that the prototype sends with the webhook event types that Managed Agents supports.